# Runbook: holding Claude Desktop updates for preinstalled SSH hosts

Use this runbook when SSH hosts carry preinstalled copies of the remote server and Claude Code (`sshHostProgramsPreinstalled`) and either the hosts must match the devices' versions or the devices run Claude Desktop earlier than 19.39161.1. The programs for a release aren't installable ahead of that release, and a device that updates too early can't connect to a host without accepted programs or reach the work running on it.

## Start the hold

* Set `disableAutoUpdates` to `true` in the profile or policy.
* Place every other app-behavior key your devices use, such as a proxy key or `claudeCodeProcessWrapperEnabled`, in that same profile or policy.
* Repeat `disableAutoUpdates` in the bootstrap server or the Enterprise Admin Console, if you use one.
* On Linux devices, hold updates from apt too.
* For the Microsoft Store package, hold updates in the Store.
* Once the hold has arrived, have every user restart Claude Desktop one time. An update downloaded before the hold can still install, so note the version that runs afterward and prepare the hosts for it.

While the hold lasts, Claude Desktop fetches nothing. Security fixes reach devices only when you distribute a release.

## Roll out each new release

1. Install the release's remote server and Claude Code on every host, next to the old versions, and check the installed files. The Claude Desktop release notes list the `Bundled Claude Code version` and the `SSH helper version`, which is the remote server's version.
2. Update one pilot device per operating system. Each pilot user starts a session on each kind of host.
3. Update the remaining devices.